A contributor preparing sample products for a demo shop is tempted to copy a well-known sneaker line and change a few letters of its name.

The `CLAUDE.md` of anthropics/commerce-agents rules that out. It states that no real company, brand, product or person appears in the repository. The only company is the fictional ACME and its lines, and every brand, prompt, schema and figure is invented there. Its advice for borderline cases is: "When in doubt, redesign rather than rename."

Two exceptions exist. The first is deployment and integration targets: the README's "MCP connectors" section, and platform and SDK names in `docs/deployment.md`, the README's deploying section and the platform tests. The second is CC0 category photos, listed in the `IMAGE-CREDITS.md` beside them. A renamed sneaker line fits neither exception, so the contributor designs an original product.